**Which resource answers which question in a Claude API cost audit**

Cost work on a Claude API project raises several different questions, and each has its own authority.

| Question | Where the answer comes from |
|---|---|
| What does this model charge, and what multipliers apply? | Anthropic's Pricing page |
| What effect have cost levers shown in measurements, and which model is the recommended starting point? | Anthropic's Cost Optimization page |
| Which models run the preserved thinking check, and what does a failed check do on each? | Anthropic's Preserved thinking page |
| How many tokens are in this prompt or file? | `count_tokens` |

**Pricing and Cost Optimization** are needed on every audit. Both are read in their current form before any dollar amount, multiplier or published figure enters the report or the codebase.

**Preserved thinking** is conditional. It becomes required reading once a candidate change would edit conversation history, `system` or `tools`, or would switch models, and it is read before that change is proposed. An audit whose shortlist contains none of those edits has no such trigger.

**`count_tokens`** answers a question of quantity. It returns a token count without running inference, so a baseline estimated from the code can get its token figures from it. It says nothing about price, which still comes from a rate.

The rows do not substitute for one another. When the Cost Optimization page cannot be reached, the Pricing page's rates do not fill the gap, and neither does recollection. The audit instead sizes each lever's expected effect in relative buckets, such as large, medium and small, and attaches no figures to them.